**Lab exercise: scoring two defect-detection prompts in Python**

An app built on the Claude API reads product reviews and flags those that report a defect. The eval set has 40 positive cases (defect reported) and 60 negative cases. The grader gives every input a result; in general that result is a score or a pass/fail, and here a case passes when the app's flag matches the label. The counts below are illustrative.

```python
def metrics(tp, fn, fp, tn):
    return {
        "precision": tp / (tp + fp),
        "recall": tp / (tp + fn),
        "specificity": tn / (tn + fp),
        "false_positive_rate": fp / (fp + tn),
        "accuracy": (tp + tn) / (tp + fn + fp + tn),
    }

a = metrics(tp=36, fn=4, fp=12, tn=48)
b = metrics(tp=28, fn=12, fp=2, tn=58)
```

**Task.** Compute both results and say which prompt is better.

**Solution.**

| | Precision | Recall | Specificity | False-positive rate | Accuracy |
|---|---|---|---|---|---|
| A | 0.75 | 0.90 | 0.80 | 0.20 | 0.84 |
| B | 0.93 | 0.70 | 0.97 | 0.03 | 0.86 |

Precision and recall describe performance on the positives, and specificity describes the negatives. The false-positive rate and accuracy are kept beside them as metrics in their own right.

Prompt B leads on accuracy by two points, yet it misses 12 defect reports where A misses 4. It gained precision and a lower false-positive rate by giving up recall, which an accuracy-only comparison would have concealed. The table does not name a winner. With one column per metric, the app's owner can see the exchange and decide whether missed defects or false alarms matter more.